Two clients keep Farida busy this week. She is a freelance IT consultant, and one client wants Claude connected to the particular login service it already pays for. The other made that connection last month and now reports that something about it isn't working. General explanations don't help her much, because each client's login service is different.

Those services are identity providers, and the Claude Help Center offers guidance sorted by provider. Inside the collection "Identity management (SSO, JIT, SCIM)" are two sub-collections. "Setup by identity provider" has 5 articles and suits the first client, who needs a new configuration. "Troubleshooting by identity provider" also has 5 articles and suits the second client, whose existing configuration has a problem. Farida opens the sub-collection that matches each job and checks it for an article on the provider that the client uses.